**Pull request: resize panoramas client-side before calling Claude**

**What changes.** The uploader used to send oversized originals to the Claude API and rescale the returned coordinates. That approach is valid, but resizing before sending is the most reliable one: the image goes out at Claude's target size, and returned coordinates apply as they are to that copy. Our viewer displays the resized copy, so it needs no conversion. Marking the original would still require scaling.

**New Python helper.**

```python
import math

def resized_size(width, height, max_edge, max_tokens):
    def fits(w, h):
        return (math.ceil(w / 28) * 28 <= max_edge and math.ceil(h / 28) * 28 <= max_edge
                and math.ceil(w / 28) * math.ceil(h / 28) <= max_tokens)
    if fits(width, height):
        return width, height
    if height > width:
        h, w = resized_size(height, width, max_edge, max_tokens)
        return w, h
    aspect = width / height
    lo, hi = 1, width  # lo always fits; hi never fits
    while lo + 1 < hi:
        mid = (lo + hi) // 2
        if fits(mid, max(round(mid / aspect), 1)):
            lo = mid
        else:
            hi = mid
    return lo, max(round(lo / aspect), 1)
```

A candidate passes when both sides, rounded up to a multiple of 28, stay within `max_edge` and its visual-token count stays within `max_tokens`. Images that fail are binary-searched for the widest passing width, with height derived from the aspect ratio and never below 1. Portrait images are swapped, solved and swapped back.

**Please review the arguments.** The limits must belong to the model being called. A 3000x1000 panorama yields:

| Model | Arguments | Result |
|---|---|---|
| Claude 4.7 and later | 2576, 4784 | 2576x859 |
| All other models | 1568, 1568 | 1568x523 |

If coordinate code assumes the wrong row, every position shifts and nothing reports an error.